# Lookup table: enrollment link calls by platform and SDK language

An enrollment link lets an end customer connect their user profile to their Anthropic organization in the Verification Portal. The call that creates it depends on where you run Claude.

**Claude API.** Send `POST /v1/user_profiles/{id}/action_urls` with `action.type` set to `enroll_end_user`. In Python:

```python
client = anthropic.Anthropic()

action_url = client.user_profiles.action_urls.create(
    "uprof_011CZkZCu8hGbp5mYRQgUmz9",
    action={"type": "enroll_end_user"},
)

print(action_url.url)
```

**Claude Platform on AWS.** Send `POST /v1/user_profiles/{id}/enrollment_url` with the header `anthropic-beta: user-profiles-2026-08-18`. Leave the body out entirely. The `url` and `expires_at` fields come back as they do from `action_urls`. Every SDK and the CLI place this call in the beta namespace, and the spelling shifts between languages:

| Language | Call |
|---|---|
| Python | `client.beta.user_profiles.create_enrollment_url()` |
| TypeScript | `client.beta.userProfiles.createEnrollmentURL()` |
| C# | `client.Beta.UserProfiles.CreateEnrollmentUrl()` |
| Go | `client.Beta.UserProfiles.NewEnrollmentURL()` |
| Java | `client.beta().userProfiles().createEnrollmentUrl()` |
| PHP | `$client->beta->userProfiles->createEnrollmentURL()` |
| Rust | `client.beta().user_profiles().create_enrollment_url()` |
| CLI | `ant beta:user-profiles create-enrollment-url` |

Go is the one that starts with `New` instead of a form of "create". TypeScript, Go and PHP capitalize `URL`, while C# and Java write `Url`.

**Microsoft Foundry.** The `action_urls` endpoint does not exist there. With a Foundry deployment hosted on Anthropic, create the link from the Claude API organization that created the user profile.